When sending fails, a real estate agency's one-click email button throws an exception, and the agent at her desk sees no explanation. The contractor who maintains it wants failures to come back as readable outcomes.

The example action handlers in the email-agent demo of Anthropic's claude-agent-sdk-demos repository show how. A handler is the async TypeScript function that runs when a user clicks an action button. Both the payment reminder and the newsletter archiving handlers wrap their email operations in try/catch. On failure they do not throw. They log at the `"error"` level through `context.log` and return a result with `success: false`:

```typescript
} catch (error) {
  context.log(`Failed to send payment reminder: ${error}`, "error");

  return {
    success: false,
    message: `Failed to send payment reminder: ${error.message}`
  };
}
```

The `message` field includes `error.message`, so the returned result states what went wrong.